Keeping a copy of the files comes first when standalone Claude Design refuses to move a design system to Claude and gives no reason; the "Download design system" button does this. The user can return later and click "Check again," then tell support if the move remains blocked. On the check card, this unexplained refusal reads "Can't move this design system."